# Validating Opaque Access Tokens in an MCP Server

A Model Context Protocol (MCP) server that uses OAuth authorization over HTTP acts as a resource server: it validates access tokens, and a party called the authorization server issues them. When those tokens are opaque, the first choice for validating them is the authorization server's own SDK or validation API, if it offers one. Another route is token introspection, defined in RFC 7662, in which the MCP server asks the authorization server about a token. An authorization server that supports introspection lists the endpoint in its metadata under `introspection_endpoint`.

## Credentials for the MCP server

Calling the introspection endpoint requires the MCP server to hold its own credentials at the authorization server, along with permission to introspect the tokens issued for it. A missing permission can be hard to spot, because the authorization server might describe valid tokens as inactive and return no error.

## Reading the response

A token is accepted only if all three conditions hold:

| Field | Condition |
| - | - |
| `active` | The value is `true`. |
| `aud` | The field is present and contains the expected audience, which is usually the MCP server's URL. |
| `exp` | The time is in the future. |

RFC 7662 treats `aud`, `scope` and `exp` as optional. Confirm that your authorization server returns all three, and enable any that it leaves out. When a response arrives with no `aud` or no `exp`, the MCP server rejects the token.

## Caching

An MCP server that keeps tokens or introspection results in a cache has two obligations. It encrypts the tokens, and it deletes each entry no later than the moment the corresponding token expires.